Truncation, timeouts and crashes are three things that the scoring function of a Claude API eval must not do, even on the longest output a model might generate. Should the scorer crash anyway, the model's answer was never assessed, so blaming the model would be wrong. The row is kept out of the model's failures and is marked with `status: error`.